**Can one profile link to two organizations, or the reverse?**

Neither is possible at the same time in the Claude Platform OAuth linked billing beta. Sending a user profile that is already tied to a different Claude organization is refused with a description beginning `This user profile already has an active connection`. Selecting an organization already tied to the app through another profile is refused with one beginning `This organization already has an active connection`. Both descriptions arrive in `error_description` under a single error code, `user_profile_already_linked`.